**Where does each group start when `k12-lesson-differentiation` tiers a science lesson?**

Each tier enters the Observation → Representation → Explanation progression at a different point, under Rule R3 of the skill's science reference in anthropics/k12-teacher-skills.

The Below tier begins at Observation → Representation, structured and with supports, then moves into Explanation with a scaffolded CER (claim, evidence, reasoning) frame. The At tier enters at Representation → Explanation and uses a standard CER. The Above tier goes from Explanation to Extension, which means generalization, a counter-phenomenon, quantification or an engineering application.

R3 calls this teaching up. Below-level scaffolds route students up to grade-level explanation rather than around it, and they are not "just simpler tasks."